**What's the `Downloadable` field on Managed Agents session files for? Safe to ignore in Go?**

Ignoring it will cost you failed requests. A file can appear in the listing for a Claude Managed Agents session without being available to download, and `Downloadable` tells you which case you have. When it is false, the download fails with a 400 error.

With the Anthropic Go SDK, test the field before requesting the content and skip to the next file. Below, `files` is the iterator from `client.Beta.Files.ListAutoPaging`, scoped to the session:

```go
for files.Next() {
    f := files.Current()
    if !f.Downloadable {
        continue
    }
    resp, err := client.Files.Download(ctx, f.ID, anthropic.FileDownloadParams{})
    if err != nil {
        panic(err)
    }
    // read resp.Body here
    resp.Body.Close()
}
```